At a local meetup, a developer will give a talk about her chess-coaching app, where Claude reasons at length over tricky endgames and answers rule questions immediately. She wants one slide that states accurately how Claude Platform classifies this behavior for data handling.

The behavior is adaptive thinking: Claude judges each request and decides whether reasoning would improve the answer. On the Messages API it is requested with `"thinking": {"type": "adaptive"}`. Its data-handling status has two parts, both applying to the `/v1/messages` endpoint:

- **HIPAA:** eligible.
- **Zero data retention:** eligible, with restrictions that apply to Covered Models.

The slide has to keep the Covered Models qualifier next to zero data retention. Writing a bare "eligible for both" would drop the one condition attached to that status.